The error bars in one chart look oddly small to a materials science postdoc. Claude has already recalculated the numbers in the paper's text from the authors' data, but she has been squinting at the figure and estimating bar heights by eye.

As a follow-up in the same Claude.ai conversation, where the manuscript and raw data are already uploaded, Claude can compare the paper's graphs, charts and tables with the raw data values to catch misrepresentations or errors. She names the figure and the elements to check:

```
Check that all bar heights, error bars, and data points in Figure 2 match
the actual data values. Show me any discrepancies.
```

This extends the verification from the reported statistics to the visual representations, so she learns whether the figure shows what the underlying data contain.